The email-sequence skill, in the Marketing plugin of Anthropic's knowledge-work-plugins repository, specifies that each email's body copy be a full draft ready to use. It should follow a clear hierarchy of hook, body and call to action (CTA). Paragraphs stay short, at 2-3 sentences maximum, and the formatting is scannable, with bold key phrases where appropriate. Personalization tokens, for example first name, company name or product used, are included where relevant.